`approve`, a function that the developer writes for a Rust Claude Managed Agents (beta) event loop, settles whether a tool call that has paused for approval is allowed or denied. It can reach the decision by asking a person, or it can apply a rule of the developer's own. Its result maps to a confirmation value.

```rust
use anthropic::types::beta::sessions::events::BetaManagedAgentsUserToolConfirmationResult as Decision;

let allowed = approve(&call.name, &call.input);
let decision = if allowed { Decision::Allow } else { Decision::Deny };
```